External mode is what the Helm chart calls manual credential provisioning for MCP tunnels on Claude Platform (research preview), selected with `setup.enabled: false`. No setup component runs, so the work is yours:

1. Copy the tunnel token from the Claude Console.
2. Generate a CA and a server certificate, for example with `openssl`.
3. Register the CA in the Console.
4. Supply the token and certificate as secrets to the stack, meaning the proxy and cloudflared containers.